# Design note: two Workspace settings that cannot be undone

Admin tooling built on the Claude API's Update Workspace endpoint (`POST /v1/organizations/workspaces/{workspace_id}`) should treat `external_key_id` and `user_profile_id` as permanent, and ask for confirmation before sending either one.

**The encryption key.** `external_key_id` is the ID of a customer-managed encryption key (CMEK) configuration, which the organization creates with the External Keys API. Setting it requires CMEK to be enabled for the organization. Once it is set, data stored for the Workspace is encrypted with the referenced key. The field is write-once: an attached key can be neither detached nor swapped for another. A tool therefore should not offer key rotation by sending a new ID. Rotation happens on the organization's cloud KMS, where the underlying key is rotated, and the Workspace keeps the same `external_key_id`.

**The user profile.** `user_profile_id` attaches a user profile to the Workspace. From then on, each inference request through that Workspace must name that profile, and the API rejects requests that name a different one or none at all. The attachment can't be replaced or removed, though sending the same ID again changes nothing. It also constrains cleanup, since the user profile can't be deleted until every Workspace that has it is archived.

**How the two interact.** A user profile can't be set on a Workspace whose External Key isn't bound to that user profile, so a permanent key choice limits which profile can follow. Separately, the default Workspace can't have a user profile, and the tool should not show that option for it.